The Models API exposes `capabilities.compaction` to callers who send the on-demand compaction beta header, `compact-2026-09-04`. The field answers one question only: does this Claude model support on-demand compaction? It says nothing about the append-only form, in which preserved thinking in the kept turns remains valid. That form's models and platforms are named in the Availability section of `https://platform.claude.com/docs/en/build-with-claude/compaction-thinking-blocks`, which is the place to check before depending on thinking surviving a compaction.